**Agent teams (Claude Code)**

Agent teams are multiple independent Claude Code sessions that work under a coordinator. Each of the coordinated sessions is called a teammate, and the coordinator is the team lead. Teammates send messages to each other, and you can interact with any one of them directly. The feature is experimental and disabled by default, so it has to be enabled before use.